Amazon Bedrock AgentCore, a set of services and tools for deploying and operating agents at scale, has two access-related features described in Anthropic's financial services guide to building autonomous AI agents. The guide says its complete session isolation ensures that agents handling different clients' data never intersect. It also says that integration with existing identity providers enables automated permission management aligned with institutional access controls.